**We pasted our whole policy into a prompt, added the content, and asked the model to approve or reject. It looked great in the demo. Why would Anthropic's cookbook steer us away from that?**

The "Content policy enforcement with Claude" cookbook calls that design a fine prototype, but says that at production volume it runs into all three review constraints: consistency, explainability and safe change. The same content can get different verdicts on different runs. A rejection's explanation is whatever prose the LLM happened to generate, and no reviewer can check it line by line. Changing the policy amounts to editing a prompt, so there is nothing to review, diff or roll back, and every past decision was made under a prompt version that nobody recorded.